Suppose a runner in a Claude Code self-hosted environment (public beta, Team and Enterprise plans) stops after draining its finished sessions, after hitting its retire time, or after being told to stop. Each of these counts as a normal exit. The environment, which depends on runners in your network to execute cloud sessions, regains that capacity when the runner is started again, so a restart is the right response. On-demand runners are handled differently: their work orders are single-use, so leave them stopped.